**Our production app runs on Claude, and I get nervous about capacity when demand spikes. A colleague mentioned something from Anthropic called Priority Tier. What is it supposed to do for us?**

Anthropic describes Priority Tier as delivering "prioritized computational resources for your production workloads." In other words, it is aimed at systems running in production, like yours, and it gives them priority on compute. Anthropic invites interested customers to meet with its AI experts through its sales contact page for Priority Tier. According to Anthropic, those experts will help with three things: optimizing costs, eliminating capacity concerns, and achieving more predictable availability during high-demand periods. The last two goals speak directly to your worry about spikes, though Anthropic's wording on availability is "more predictable."